**Q: Do I have to use the exact phrase "discover brand" for Brand Voice's discover-brand skill to apply?**

No. The description of the discover-brand skill, part of Tribe AI's Brand Voice plugin for Claude Cowork, lists a range of requests for which the skill should be used. "Discover brand materials" and "discover brand voice" are among them, but so are everyday phrasings such as "find our style guide", "where are our brand docs", "do we have a style guide", "audit brand content" and "find brand assets". The common thread is a user wanting to locate or take stock of the company's brand materials on connected platforms such as Notion, Google Drive or Slack.